After a weekend hackathon, a fitness startup has a pile of throwaway agent setups and writes a PHP cleanup script to remove them all. Some can be removed, and others cannot.

The rule behind this belongs to Claude Managed Agents. An environment, the configuration a session is given through `environmentID`, can be deleted only if no sessions reference it. In the Claude PHP SDK the beta call takes the environment's ID:

```php
// Only if no sessions reference it
$client->beta->environments->delete($environment->id);
```

For an environment that sessions still reference, the script has another route. `$client->beta->environments->archive($environment->id)` makes the environment read-only while existing sessions continue. Hackathon sessions that are no longer wanted can themselves be removed with `$client->beta->sessions->delete($session->id)`.